**Live data without building a separate API**

A developer who wants an interface to fetch and refresh data would, with a standalone web app, have to build an API, handle authentication and manage state. That work is avoided when the interface runs inside a Model Context Protocol (MCP) host and reuses patterns MCP already has. Any tool on the MCP server is callable from the interface, and new results arrive as the host pushes them. This two-way exchange, known as bidirectional data flow, is a property of MCP Apps, the in-chat HTML interfaces that MCP servers return.